`GET /v1/compliance/activities`, the Activity Feed list endpoint of the Claude Compliance API, can return 404 `not_found_error` with the message `Not found` although its path holds no resource ID. That body serves both for a request that did not authenticate and for a path that does not exist, with matching status, type and message, so the response alone cannot separate the two. Once the `x-api-key` header and the key are confirmed correct, a single failing path among working ones should be checked against the Compliance API reference.